**Q: Once we turn on unified Claude, nothing from Cowork runs on people's laptops anymore. Is that correct?**

No, some work can still run locally. After unified Claude is on for a member, the tasks that they start in a conversation run in the cloud. If Cowork is also on for that member, two kinds of task can still run on their computer:

- A new scheduled task
- A new task in an existing local project

For an organization under the HIPAA configuration, this matters because Cowork (local mode), meaning local Cowork sessions in Claude Desktop, stores task data on the member's computer. Securing and deleting that data is your organization's responsibility, so keep those computers in your data-handling plans.